For a training lab full of new hires, platform engineer Sven wants every sandboxed command in Claude Code to reach GitHub and npm and nothing else, no matter what trainees add to their own settings files.

He can deploy this `managed-settings.json`, which combines an allowlist with a lock on it:

```json
{
  "sandbox": {
    "network": {
      "allowManagedDomainsOnly": true,
      "allowedDomains": ["github.com", "*.npmjs.org"]
    }
  }
}
```

`allowedDomains` names the permitted destinations: the exact host `github.com` and every subdomain of `npmjs.org`. `allowManagedDomainsOnly`, a key that works only in managed settings, locks the sandbox network allowlist to those managed entries, so Claude Code ignores any domains that developers add and blocks a non-allowed domain automatically. The `WebFetch` tool doesn't read this key by default and keeps following its own permission rules.